**Q: I've been writing Terraform for years, and I was about to key a map on group name from Anthropic's RBAC groups data source. My hunch is that names aren't guaranteed to be unique there. Correct?**

Your hunch is correct. In the Anthropic Terraform provider's `anthropic_beta_rbac_groups` data source, each item's `name` (String) is the name of the RBAC (role-based access control) Group, and it is described as "Not uniqueness-enforced." Two groups in the `items` list could therefore carry the same name, which would collide in a map keyed on `name`. Each item also has `id` (String), the ID of the RBAC Group, which you can use to refer to a specific group. Both attributes are read-only, and the provider is in public beta.